# How to list every member's effective spend limit with the Claude Enterprise Admin API

An effective spend limit is the cap on usage credit spending that actually applies to a member after overrides and defaults are resolved. The Claude Enterprise Admin API is in public beta for organizations on Enterprise plans with usage credits enabled.

**1. Send the request.** Use an Admin API key with the `read:spend_limits` scope and pass it in the `x-api-key` header.

```bash
curl "https://api.anthropic.com/v1/organizations/spend_limits/effective?limit=20" \
  -H "x-api-key: $ANTHROPIC_ADMIN_KEY"
```

**2. Adjust the query if needed.** All three parameters are optional. `user_ids[]` narrows the result to at most 100 `user_...` IDs and defaults to all members; an ID that isn't a current member is silently omitted. `limit` sets rows per page from 1 to 1000, with a default of 20. `page` takes the `next_page` value of an earlier response.

**3. Read the rows.** `data` holds one SpendSummary per current member, newest joiner first, and leaves out ex-members. A SpendSummary is a computed report row with no `id`, so it can't be addressed by itself. Its fields are `scope` (type `"user"`), `amount`, `currency`, `period`, `source`, `spend_limit_id` and `period_to_date_spend`. The `amount` is the effective limit in minor units, where `null` means unlimited and `"0"` means usage credits are disabled. `period_to_date_spend` is the usage credit accrued since the current period began, also in minor units. Members with no per-user override show a `source.type` of `seat_tier`, `rbac_group` or `organization`.

**4. Continue paging.** Pass `next_page` unchanged as `page`, keep the other parameters the same, and stop when `next_page` is `null`.